A brewery's production assistant carries everything in one oversized prompt: batch scaling steps, a pasted Python script, and tables of hop varieties. All of it is sent even when a brewer only asks about the cleaning schedule.

Agent Skills suit this material. A Skill is an organized folder of instructions, scripts, and resources that Claude loads dynamically to perform a specialized task. Agent Skills launched in beta on October 16, 2025, under the beta identifier `skills-2025-10-02`. The developer can move the scaling steps, the script, and the hop tables into a batch scaling Skill, so the procedure lives in its own folder rather than in the prompt.

One condition came with the launch: Skills required the code execution tool to be enabled. The brewery's requests therefore need that tool switched on alongside the Skill.